The Claude Compliance API has over 100 integrations, according to an entry in Anthropic's Claude changelog titled "Over 100 Claude Compliance API integrations." These integrations let IT and security teams send Claude data to security and compliance tools their organizations already use. The announcement applies to two account types: Claude Enterprise and the Claude Platform, which the changelog tags as Enterprise and API.